**Fields of an MCP prompt definition**

A prompt definition is what the Model Context Protocol (MCP) method `prompts/list` returns for each prompt, a prompt being a reusable template offered by a server. The definition below has a `name`, a `title`, a `description` and an `arguments` array. Each entry in that array has its own `name` and `description`, and may add a `required` flag.

```json
{
  "name": "plan-vacation",
  "title": "Plan a vacation",
  "description": "Guide through vacation planning process",
  "arguments": [
    {
      "name": "origin",
      "description": "City to depart from",
      "required": true
    },
    {
      "name": "budget",
      "description": "Total budget in USD",
      "required": false
    }
  ]
}
```